A substitute arrives twenty minutes before an eighth-grade English class and needs to know what to gather and how the period divides up. In an ELA plan from Anthropic's `k12-lesson-plan-creation` skill, the opening "At a glance" section holds that information.

It quotes the standard verbatim in a `special` callout. That is the plan's one verbatim quote of the standard; everywhere else, standards go by code plus a short gist. Next is a one-line lesson arc naming the phases with minutes, there so the period's shape is visible before any detail. The anchor text is listed by title, genre and Lexile if known, or carries a [suggested] flag when the skill chose the text rather than the teacher. A materials list names each item plainly, for example "Picture cards, 18".